**Letting a contributor without write access use `@claude`**

By default, a person who can't write to the repository can't start Claude from an issue or pull request, since the Claude Code GitHub Action fails the run at its write access check. The check concerns issue and pull request events, and it is bypassed for events that no user authors, a `schedule` trigger being one example. To make an exception for particular people, configure two inputs together. Supply your own token through `github_token`, and name the permitted users in `allowed_non_write_users`.